As a placeholder, a developer at a kayak-tour operator made his prompt-review server reply with HTTP 200 and the text "OK". Anthropic's trial request reaches it, yet the trial fails.

The trial is **Test connection** for Inference hooks, the Claude Enterprise feature that holds prompts and tool calls for an AI security server's allow or deny verdict. His result is "Unparseable response": the server responded, but the body isn't a valid verdict.

Related results point elsewhere. "Timeout" means that no verdict came within the timeout. "Non-200 status" means any status other than 200; redirects aren't followed and count as failures. "Signing secret required" isn't about the server: the organization has no signing secret, so the test would go unsigned. Clicking **Generate secret** under **Request signing** and testing again resolves it.